Every morning Gareth, a hobbyist who writes small automation scripts, opens a terminal, starts Claude Code straight away and is asked once more whether he trusts the folder. He has said yes for two weeks and has been hunting through settings for a way to make the answer stick.

The cause is where he starts. His terminal opens in his home directory, and when Claude Code is launched directly there, accepting the workspace trust dialog counts for the current session only. The acceptance is never written to disk, so the prompt returns on each launch. No setting exists to persist it, so his search cannot succeed.

The fix is to change into a project subdirectory first, for example a folder that holds his scripts, and start Claude Code from there. In such a folder, trust acceptance is saved per directory.